To switch a disabled Claude API key back on from a shell, put the ID of that key in `API_KEY_ID` and the credential for the request in `ANTHROPIC_API_KEY`, then run this command:

```bash
curl https://api.anthropic.com/v1/organizations/api_keys/$API_KEY_ID/enable \
    -X POST \
    -H 'Content-Length: 0' \
    -H 'anthropic-version: 2026-10-21' \
    -H "Authorization: Bearer $ANTHROPIC_API_KEY"
```

No request body is sent, which is what `Content-Length: 0` declares. The command calls Enable API Key. It can't restore archived or expired keys, and disabled Admin API keys need the Console.